At the end of setup, a shop owner is asked to approve saving her plant details and wants to know what a yes does, and whether she can skip the saved pages. In Claude for Manufacturing, a reference plugin in anthropics/claude-plugins-official that is not actively maintained, a save writes the files at `profile_path` and `rates_path`, then follows the `after_any_change` steps from `plant_setup.py`'s `install`. A first save goes step by step: `render` each file (adding `--kind rates` for the rates file), read the page before publishing if it already exists, publish with the printed `file_path` and `files`, read the file back, and give the line from `saved` word for word. Answering `"yes, folder only"` skips the pages. In Cowork the files then last only for that task, and the skill must tell her so.